**Still scripting `create` calls for every agent: is there something better?**

*Our deploy script runs `ant beta:agents create` plus similar commands for environments and vaults. I believed that was the only way to manage Claude Managed Agents resources from a repo.*

The recommended flow is `ant apply`. You keep one file per resource in the repository (a directory, for a skill) and sync them with that command. It covers agents, environments, skills, memory stores, vaults and deployments.

Check your CLI first:

```sh
ant --version
ant apply agents/summarizer.md environments/cloud.yaml
```

You need `ant` 2.18.0 or later, because earlier versions can refuse to apply some agents and deployments. Name the specific files you want applied. A directory argument is walked to any depth, and everything in it that looks like a resource gets applied.